**An exchange that may need manual setup in Tres Finance**

Sometimes the lookup of an exchange's credential fields comes back with nothing. Claude then tells the user that manual setup may be needed for that exchange, and it provides a link to the guide. The lookup is the TRES MCP query `exchangeRequiredFields`:

```graphql
exchangeRequiredFields {
  requiredFields(exchangeName: "<exchange_id_lowercase>") {
    name
    type
    description
    mapping
  }
}
```

This fallback is defined by tres-wallets-upload, a skill in the TRES Finance plugin for Claude Code.